**Q: I added `fallbackModel` to my settings and restarted Claude Code, but there's no startup message and `/status` says nothing about it. Did my config get ignored?**

Silence there doesn't mean it was ignored. Claude Code gives no confirmation of a fallback model chain (the ordered list of models it tries when the primary fails) at startup, and `/status` doesn't show the chain either. That holds whether you configured it through the `fallbackModel` setting or the `--fallback-model` flag.

The first visible evidence comes when a switch actually happens. In an interactive session, Claude Code displays a notice when it changes models.